In a single afternoon, an operations manager at a staffing agency has to answer a request for proposals, write a blog post and drop an update in the team's Slack. She wants to know how buttoned-up each should be. The tone model in Tribe AI's Brand Voice plugin for Claude Cowork calls this dimension formality and gives it three levels. High means complete sentences, industry terminology and a structured format, suited to proposals, RFPs and enterprise comms. Medium is clear and professional but conversational, for most emails, presentations and blog posts. Low uses casual language and contractions and lets personality show through, for social media, internal comms and Slack. Her RFP response lands at High, the blog post at Medium and the Slack update at Low.